At minimum, an Owner needs one connector for Documents and one for Chat to give a Team or Enterprise organization a working search project in Claude. An Email connector can be skipped, although adding one is recommended. A connector links the project to a work tool, and any connector that is not enabled stays unavailable in the project. These choices come up during enterprise search setup, reached by opening "Ask Your Org" in the left menu and picking "Set up for your org". An Owner who does not want the project picks "Disable" there instead.